The `regenerate_signing_secret` call for organization webhook endpoints in the Claude API (`POST /v1/organizations/webhooks/{webhook_endpoint_id}/regenerate_signing_secret`) hands back the new signing secret in its own response and nowhere else. No other response includes it. Because the old secret stops working immediately, the caller should capture the `signing_secret` value from this response. The endpoint is in beta and needs the `anthropic-beta: webhooks-2026-10-07` header.